A prompt verdict that arrives too slowly is treated by Inference hooks, a Claude Enterprise feature, as though the AI security server could not be reached. The clock runs over the whole exchange with that server, which allows or denies each prompt. By default the allowance is 5,000ms, and it can be set anywhere between 1 and 10,000ms; the right number is the smallest one your server hits reliably. The control is named **Prompt verdict timeout (ms)**. Look for it beneath **Check prompts and tool calls**, and if that switch is missing from the page, look under **Failure handling**.